Some refusals to attach your Amazon S3 bucket to a workspace come from how your organization is set up. With Enterprise Frontier Safeguards (EFS, beta), the Claude Admin API reports two such cases. If an organization policy rejects the request, such as one that requires Anthropic Human Review, the code is `workspace_policy_violation`. If the organization holds a Business Associate Agreement (BAA), someone has to turn on EFS in the Claude Console and select the protected health information checkbox, and the code for that case is `baa_confirmation_required`. Either failure changes nothing unless the error's `message` lists saved changes.